If a colleague wants to see what came out of a multi-step task you gave Claude, share the individual artifact created during that work. Passing along the entire session is not possible, because session sharing is among the capabilities not yet available in Claude Cowork. For example, a person on a paid plan who made an artifact in a Cowork session can share that artifact, while the session itself stays unshared.